Picture a research agent that runs a web search, opens one result, and then follows a full address printed on that page. Both fetches are permitted on Claude Managed Agents (beta), since search result addresses and URLs shown in full on previously fetched pages are accepted origins, though PDFs are excluded. URLs typed in user messages (relayed end-user text included), written in a `user.define_outcome` description, or returned by a directly called custom tool also count, unless that result carries `is_error: true`. The tool enforcing this prior-appearance requirement is `web_fetch`, which opens nothing else.